**`SubagentStartHookInput` (Claude Agent SDK, Python)**

`SubagentStartHookInput` describes the input for `SubagentStart` hook events in the `claude-agent-sdk` Python package. It adds just three required fields to `BaseHookInput`, the base type shared by all hook inputs: `hook_event_name`, fixed to `"SubagentStart"`; `agent_id`, the subagent's unique identifier; and `agent_type`, the type of the subagent. Everything else, such as `session_id` and `cwd`, is inherited.

```python
class SubagentStartHookInput(BaseHookInput):
    hook_event_name: Literal["SubagentStart"]
    agent_id: str
    agent_type: str
```